**Could you give a small worked case of what lands in Claude's thinking versus what lands in the answer?**

Take a shopping question: a $120 jacket is 25% off, the buyer has a $15 coupon, sales tax is 8%, and they ask which reduction should apply first. Claude works out both orders in a thinking block, the part of the response for its reasoning. Discount first gives $75.00, and coupon first gives $78.75. The conclusion arrives separately, in its own text block: apply the discount first and pay $81.00.

In the Messages API response from `claude-opus-5-6` with `thinking={"type": "adaptive"}`, that text block begins "Apply the 25% discount first, then the $15 coupon." The comparison itself isn't displayed there, since thinking text is hidden by default.